**Q: I'd like to know how many credits a QuickDesign generation will use before I kick it off. Is there a way to check from the terminal?**

The QuickDesign CLI has a `cost` command for credit pricing:

```text
cost [slug] [--category <c>] [-d <sec>] [-r <res>] [--num <n>] [--json]
```

It shows model pricing from the live registry. When you give it a slug plus parameters, it computes the exact credit cost for that combination. The slug and all the flags are optional, so running `quickdesign cost` alone gives you the model pricing, and adding a slug with options such as `-d <sec>`, `-r <res>` or `--num <n>` gives you the precise figure.